**Q: Which Claude models can I call with the Messages API? Is there a compatibility list I should check first?**

You don't need to cross-check one. The Messages API, Anthropic's interface for prompting Claude models directly, has the status "Available" for all models on every platform that supports it. No model is left out.

That holds whether you go through the Claude API itself or through one of the supported offerings on AWS, Google Cloud or Microsoft Foundry. A basic Python SDK request to Claude Opus 5.6 looks like this:

```python
import anthropic

message = anthropic.Anthropic().messages.create(
    model="claude-opus-5-6",
    max_tokens=1024,
    messages=[{"role": "user", "content": "Hello, Claude"}],
)
print(message)
```

The `model` parameter selects which Claude model answers the request.